# Worked example: reading a subscription's history from Claude Compliance API activities

An administrator wants to reconstruct what happened to a Team subscription. Suppose the Claude Compliance API feed, `GET /v1/compliance/activities`, yields these five activities, arranged here from oldest to newest, with `actor` and other common fields omitted.

```json
[
  {"type": "subscription_started"},
  {"type": "subscription_quantity_updated",
   "added_seats": 10, "previous_quantity": 25, "new_quantity": 35},
  {"type": "subscription_cancellation_scheduled"},
  {"type": "subscription_resumed"},
  {"type": "subscription_renewed",
   "billing_interval": "annual", "plan_type": "team"}
]
```

**First record.** A `subscription_started` activity means that a new subscription was created. The type covers both Team and Enterprise subscriptions.

**Second record.** The contracted seat quantity changed. Ten seats were added (`added_seats`), the contract stood at 25 beforehand (`previous_quantity`), and it stood at 35 afterward (`new_quantity`). Of the three numbers, `previous_quantity` is the optional, nullable one, so another record of this type might show only the other two.

**Third record.** A cancellation was scheduled for the end of the billing period. The activity records the scheduling, which can still be undone.

**Fourth record.** The `subscription_resumed` activity shows that the scheduled cancellation was reversed. A reader who stopped at the third record would have missed this.

**Fifth record.** The subscription was renewed. The `billing_interval` field gives the interval, with values such as monthly or annual, and `plan_type` gives the plan being renewed into, here team. Both fields are optional on `subscription_renewed`.

Read together, the five activities say that the subscription was created, grew from 25 to 35 contracted seats, had a cancellation scheduled and then withdrawn, and renewed as an annual Team plan.